Inkbox, listed in the Claude marketplace, lets an AI assistant work from its own inbox. According to the listing, the assistant reads and sends email there and keeps its threads organized. It also handles its own text and iMessage conversations, and it can review call history along with the transcripts of those calls.